**Q: Since we updated the self-hosted Agent Proxy for our Claude Code runners, some requests fail. How can I tell whether TLS is to blame?**

With a new or updated proxy, one cause is its TLS key exchange, which a program in a session, a server, a firewall, or a TLS-inspecting device can refuse. A refusal can show up in three ways, and each has something else to check first:

* A 502 with `target TLS handshake failed`: rule out the certificates the proxy trusts.
* A 403 from a host, possibly from a firewall in front of it: check the request's credentials.
* An `agent_proxy_mitm_handshake_failed` log line: check that the program trusts the proxy's interception certificate authority (CA).

If those checks pass, test with `SELF_HOSTED_AGENT_PROXY_DISABLE_STRONG_TLS`, which switches the proxy to the key exchange of earlier releases.